A freelance food writer has kept recipes, interview notes and restaurant impressions in Evernote for a long time. When she drafts an article with Claude, she keeps switching windows to copy passages over, and she wants Claude to draw on that material directly.

The Evernote plugin is built for this. It is listed in the Claude marketplace at claude.com/marketplace/plugins/evernote, where an "Add to Claude" link opens in a new tab. The listing sums up its purpose this way: "Connect Evernote to search, edit, and organize your notes, create new ones, and bring your knowledge into every conversation." With Evernote connected to Claude, she can look up an old interview, revise a recipe note, tidy her collection or start a fresh note from inside the conversation where she is writing.